**Q: I'm new here and calling the Claude API directly. A tutorial showed Claude running my tools from a Python script it wrote itself. Which models can I pick for that?**

That feature is programmatic tool calling, and on the Claude API it works in the Messages API with these models:

- **Fable:** Claude Fable 5.2, 5.1, and 5
- **Mythos:** Claude Mythos 5.2, 5.1, 5, and Claude Mythos Preview
- **Opus:** Claude Opus 5.6, 5.5, 5, 4.8, 4.7, 4.6, and 4.5
- **Sonnet:** Claude Sonnet 5.6, 5.5, 5, and 4.6
- **Haiku:** Claude Haiku 5.5

You also need the code execution tool, the container where the script runs, at version `code_execution_20260120` or later. This list is specific to the Claude API; the other supported platforms list fewer models.